Before launch, the product manager of a concert listings app labels each dependency as finished or still experimental. She asks an engineer how to label the piece that keeps Claude's web lookups on venue and ticketing sites. He answers that it depends on which API the app calls.

The piece is web domain restrictions: the `allowed_domains` and `blocked_domains` lists on the `web_search` and `web_fetch` tools. Its status differs by API.

| API | Status |
| --- | --- |
| Messages API | Available |
| Managed Agents | Beta |

If the app sends Messages API requests, it sets the lists on the tool in the request, and the label is Available. If it runs an agent on Claude Managed Agents, it sets the same fields on the agent toolset, the label is Beta, and the `managed-agents-2026-04-01` beta header is required.